Prepaid value left on a yearly Claude Pro subscription can carry forward as credit toward future subscription costs when the subscriber switches to Claude Max. Two conditions apply: the leftover annual balance has to exceed the price of Max, and the billing address has to match the one on the earlier subscription. With a new address, the route is to cancel Pro and start Max only after Pro's end date has arrived. People who subscribed through Google Play get extra days on the new plan for their unused value instead.